**Getting a timeline from Claude Sonnet 5.6**

To get a timeline from Claude Sonnet 5.6, ask for it and name who will do the work. A prompt for a rollout plan, for example, could say that your engineering team will perform the steps and that you want a timeline. Otherwise the plan might skip timelines and waiting periods, and a time estimate for a task you hand over will usually treat the model as the worker. Those rough estimates draw on a short note about the model's approximate writing speed, which the Claude API adds to the system prompt.